**Q: I'm new to this. Where does the WisdomAI plugin get its understanding of a company's business? I assumed it picks things up from existing material like docs and old queries.**

That assumption matches what WisdomAI's Claude marketplace listing claims. The listing says business context "strengthens continuously" as WisdomAI learns from six kinds of material: documents, query logs, catalogs, semantic layers, dbt, and BI (business intelligence) metadata. Documents and query logs are the two you guessed. Catalogs and semantic layers are the systems that the listing credits with providing definitions. The listing presents this learning as ongoing, so the business context WisdomAI draws on is meant to keep strengthening over time.